**Briefing: Recent News & Developments in the Sales/BD Tear Sheet**

**Context.** The S&P Global plugin in the anthropics/financial-services repository offers a tear-sheet skill that produces short company briefings. Its Sales/Business Development template prepares a sales team to meet a prospect, and its sixth part covers recent news.

**Shape.** The news appears as 3-5 bullets of one sentence each. The newest item comes first, and a date is included if one is available.

**Order.** The latest earnings report leads. The template treats it as the most important recent event for a sales meeting and as the context for everything else. After it come M&A, product launches, leadership changes and major wins.

**What lies ahead.** The news closes with upcoming catalysts, meaning events still to come, under a "**Coming Up:**" label. Examples include upcoming earnings dates, pending divestitures, product launches, investor days and regulatory milestones. Claude pulls them from earnings call commentary and from M&A data on pending transactions. The template's reasoning is that such events create natural engagement windows for outreach and are often the best reason to get in touch, as in its sample line "I noticed you have your Investor Day coming up in Q2...".

**Presentation.** The news sits inside a document meant to be the warmest and most readable of the tear sheets. The content stays rigorous, but the formatting should feel like a briefing memo rather than a data terminal. Body text uses the full 9pt (size: 18) without compression, and body paragraphs take 1.15x line spacing, since this template counts whitespace as a feature rather than waste.